The tunnel client's `doctor` check decides when the direct route to Anthropic can close during a forward proxy migration. In Claude Enterprise, when an MCP tunnel stack is already running and you move it behind your network's HTTP forward proxy, ask the network team to leave the direct route open. It has to remain available until `doctor`, the command that shows how the client connects to Anthropic, confirms that the client goes through the forward proxy.